A project management AI agent was the illustrative example Anthropic used on May 22, 2025 to show four new Anthropic API capabilities working together. In the example, the agent uses the MCP connector, which links Claude to remote Model Context Protocol servers, with Asana to reference tasks and assign work. It uploads relevant reports via the Files API and analyzes progress and risks with the code execution tool. Extended prompt caching keeps costs down while the agent maintains full context throughout.